Priya runs operations at a small furniture importer. Every Monday she pastes shipment data into Claude, explains her report layout again, and then walks two coworkers through the same routine. She suspects Claude can be set up to handle more of this, but she doesn't know where to begin.

Claude can be customized in three ways, and each one addresses a different part of her problem:

- **MCP connectors** give Claude access to a tool or data source, which addresses the pasting.
- **Skills** teach Claude how to do a task the way she or her team does it, which addresses the repeated layout explanation.
- **Plugins** package skills, MCP connectors, commands, and agents into one unit that is installed once and can be shared with others, which addresses the coworkers.

She adds all three in claude.ai or the Claude desktop app, from **Customize** in the sidebar.